**Trade terms versus private vocabulary in Clinical Trial Forecast reports**

The prompt `condense_part.md`, part of the Clinical Trial Forecast skill in Anthropic's anthropics/life-sciences repository, separates two kinds of technical language when Claude shortens a report part. The intended reader has a background in pharma development or biostatistics modelling.

| | Standard terms of the trade | The simulation model's private vocabulary |
|---|---|---|
| Examples | Responder difference in percentage points, non-responder imputation, estimand, co-primary, alpha allocation, attenuation, winner's curse, tetrachoric correlation, mixture prior, conditional power, Monte Carlo interval | Parameter ids; symbols such as θ, K, W and R; labels the model gave a component or a scenario |
| Rule | Use them, with no explanation | Keep them out of the text |
| What to write | The term itself | What the thing is and, for a scenario, what it assumes |

The distinction carries over into compression. When prose becomes bullets, a plain-language name must never be swapped for a parameter id or symbol. Each bullet is one complete sentence of 18 to 30 words, and numbers retain their conditions and citations. Fragments and parenthetical stacks of numbers are ruled out. List items go on separate lines with a blank line ahead of the list, because an inline run of the form " - item - item" fails to render.

Rewording has a firm limit. The agent doing the condensing has no tools, is forbidden to add facts, and may not alter any number, parameter name, citation or figure reference that it keeps.